"The hints in my editor changed, but the game plays the same." A developer at an indie studio writes this after a routine package update. Her Python tool generates villager dialogue with Claude, the update raised only the middle number of the version, and one of her annotations no longer matches what the library declares.

The versioning policy of the Anthropic Python SDK (the `anthropic` package) allows this. The package generally follows SemVer, the major.minor.patch numbering convention, with some exceptions. One exception covers changes that only affect static types, meaning the annotations that editors and type checkers read. Such a change may be backward-incompatible and still ship in a minor version, on the condition that it does not break runtime behavior.

If the cause is a types-only change, her dialogue tool keeps running as before, and the fix is to update her annotation to match.